**`agent.mcp_tool_result` as an error report**

Besides delivering tool output, `agent.mcp_tool_result` reports token trouble for workload authorization grants (beta) in Claude Managed Agents. If Anthropic can't get a valid token for a `wag` credential during a tool call, or the MCP server rejects the token then, the session emits this event with `is_error` set. The field is `isError` in the Java and PHP SDKs and `IsError` in the C# and Go SDKs.